**How does an agent loop pick up again after Claude is cut off around a tool call?**

*First time building on the Claude API, using Claude Opus 5.6. The response ran out of context and ends in an "interrupted" note.*

That note is a progress update (beta), a `thinking` block standing in for unfinished work. Supported models such as Claude Opus 5.6 can end with one after stopping on `max_tokens`, `model_context_window_exceeded` or `stop_sequence` shortly after a tool call or result.

Continuing takes two steps:

1. Send the assistant message back unchanged, including that final block.
2. Add a `user` message holding a `tool_result` for each `tool_use` block in the assistant message. Two `tool_use` blocks need two `tool_result` blocks.